`query()` in the TypeScript Claude Agent SDK enables HTML option previews when its options include `toolConfig: { askUserQuestion: { previewFormat: "html" } }` together with a `canUseTool` callback. The callback receives Claude's clarifying questions as `AskUserQuestion` calls, and there `input.questions[].options[].preview` is either an HTML string or `undefined`.

```typescript
import { query } from "@anthropic-ai/claude-agent-sdk";

for await (const message of query({
  prompt: "Help me choose a card layout",
  options: {
    toolConfig: {
      askUserQuestion: { previewFormat: "html" }
    },
    canUseTool: async (toolName, input) => {
      // input.questions[].options[].preview is an HTML string or undefined
      return { behavior: "allow", updatedInput: input };
    }
  }
})) {
  // ...
}
```